**Starting a Claude Managed Agents session on Amazon Bedrock**

To open a new Claude Managed Agents session on Amazon Bedrock (a beta API), you need to say which agent to run and which sandbox its built-in tools use. Those two values go in the required body fields `agent` and `environment_id`. A spend ceiling (`budget`), an IAM role for the session (`execution_identity`) and opening messages (`initial_events`) can be added but are not required, and neither are the `anthropic-version` and `anthropic-beta` headers. The request goes to the Create Session endpoint:

```
POST /anthropic/v1/sessions
```